Aiko's firmware team reports turns that fail after a long stretch of thinking, ending with `API Error: Stream idle timeout - no chunks received`. She looks in the proxy log for retried requests after the long one and finds none, so she doubts that it is the timeout problem another team had.

It is the same problem. Behind a Claude apps gateway, Claude Code ends a stream that has carried only pings for too long and normally re-sends the request without streaming. Aiko's developers have set `CLAUDE_CODE_DISABLE_NONSTREAMING_FALLBACK` to `1`, so no requests without streaming appear and the turn ends with that API error. The same fix applies: she raises `CLAUDE_STREAM_IDLE_TIMEOUT_MS` in a gateway policy, restarts the gateway so that it reads the edited `gateway.yaml`, and has developers restart Claude Code.